A developer who writes his own retry logic sees Claude Fable 5 get blocked halfway through a long streamed explanation. To avoid starting over, he pastes the half-finished text into the history as though it were a completed assistant reply and asks Opus 4.8 to carry on.

Without server-side fallback, the Claude API offers a proper route. After a mid-stream block, `stop_details` includes `fallback_has_prefill_claim: true` alongside the `fallback_credit_token`. That grant lets the subsequent Opus 4.8 request append the partial output as an assistant prefill, text the model continues from, which Opus 4.8 requests normally do not allow. Use it rather than presenting the fragment as a finished turn.

To redeem the token, send the `anthropic-beta: fallback-credit-2026-06-01` header, pass `fallback_credit_token` as a top-level parameter, and keep the blocked request's `system`, `messages` and `tools`. The token is valid for 5 minutes, from the same org and workspace. Leave out earlier `thinking` and `tool_use` blocks.